**Q: I cloned anthropics/claude-agent-sdk-demos and opened the hello-world-v2 folder, but I'm a beginner and can't tell how to launch it. What do I type?**

Install the dependencies first, then run the TypeScript script with a mode name after it. The example demonstrates the Claude Agent SDK's V2 Session API (the `unstable_v2_*` functions), and it offers four modes:

```bash
npm install
npx tsx v2-examples.ts basic       # Basic session
npx tsx v2-examples.ts multi-turn  # Multi-turn conversation
npx tsx v2-examples.ts one-shot    # unstable_v2_prompt()
npx tsx v2-examples.ts resume      # Session persistence
```

Choose `basic` to see a plain session and `multi-turn` for a conversation of several turns. The `one-shot` mode uses `unstable_v2_prompt()`, which returns a result directly, and `resume` shows session persistence.